The grade dict is one of four items that each eval run in `/claude-api hillclimb` must save for every case of a Claude-powered app. The other three are the full transcript, the `model` field, and the `usage` field with its input, output and cache token counts. A run that reports only an aggregate score for all cases together falls short of this requirement, however accurate that single number is.